Marek works in a huge monorepo at a bank's mobile team. Each separate git working copy that Claude Code makes for him checks out folders he never touches, duplicates a large directory, and doesn't start from the commit he wants.

The `worktree` settings in Claude Code configure how it creates git worktrees, and one key answers each complaint:

- `worktree.baseRef` branches new worktrees from either the remote default branch or his local HEAD.
- `worktree.sparsePaths` checks out only the directories he needs in each worktree.
- `worktree.symlinkDirectories` symlinks large directories into each worktree instead of duplicating them.

All three can go in any settings file: user (`~/.claude/settings.json`), project (`.claude/settings.json`), local (`.claude/settings.local.json`) or managed. Marek could use the local file for this repository, or the project file if the choice belongs to the project.